**I'd like a dashboard of how often people read their chats. Can I count `claude_chat_viewed` in the Compliance API Activity Feed?**

That count measures app loads, not human views. Activities of the form `claude_*_viewed`, including `claude_chat_viewed`, `claude_file_viewed` and `claude_project_viewed`, are logged every time a Claude app loads the chat, file or project from Anthropic's servers. Repeat loads aren't deduplicated.

The web, desktop and mobile apps fetch content at different moments, sometimes in the background. They can also show a cached copy without loading anything. As a result, totals differ by platform, and they match neither the number of messages sent nor the number of screens someone looked at.